**Q: My call to fetch a Claude model's info came back with a 400. Are there specific error codes for that endpoint, and where in the body would I find them?**

Yes. The Get a Model endpoint of the Claude Models API, `GET /v1/models/{model_id}`, has two listed error codes: `claude_code_key_creator_not_member` and `organization_on_hold`. Both arrive with HTTP status 400, so the status alone doesn't tell them apart. The code is the value of `error.details.error_code` in the response body, which is the field to inspect. These two are not the only possible failures, because any method, this one included, can also return the API's general HTTP errors.